**Making the whole company sign in again**

After reorganizing access groups, an IT director named Kwame wants a clean cut: every developer who uses Claude Code through the company's Claude apps gateway should sign in again right away. His first idea is to email everyone and ask them to log out.

The gateway lets him force it in two ordered steps. First he revokes refresh tokens in the identity provider (IdP), the service that handles the company's logins. Then he replaces the whole `session.jwt_secret` value, the secret that signs the gateway's tokens, with a new secret and rolls the deployment.

This differs from staged rotation, where the old secret stays in an array beside the new one so that existing sessions remain valid. Here Kwame keeps no old secret in the field, and everyone signs in again at once.